**The shared runner's delegation suffix**

The shared runner in Anthropic's Python Agent SDK workshop (anthropics/agent-sdk-workshop) automatically adds a "you can delegate to these sub-agents" suffix to the system prompt. Sub-agents are helper agents that take delegated work, and the suffix exists because the main agent needs to be told to delegate. Anyone who overrides the system prompt assembly might lose the suffix, which can leave the sub-agents unused.